"Verification prompts for the student" is a checklist in the intake summary produced by the client-intake skill of Anthropic's claude-for-legal legal-clinic plugin, to be completed before analysis. It has three kinds of item. Specific facts the intake relies on are confirmed with the client or documents. Deadline dates are confirmed from the actual notice or court document, not from the client's memory. Any legal conclusion in the summary is treated as a starting hypothesis that must be researched before anyone relies on it.